**Q: A colleague told me the browser toolset in Anthropic's SDK is only beta on the direct API and already stable on the cloud platforms. True?**

That's mistaken. The browser and computer use SDK toolsets, which let Claude operate a web browser or a desktop from the Python or TypeScript SDK, are in beta on every platform that carries them. The Claude API, Claude Models on Google Cloud (both Anthropic managed and Google managed), Amazon Bedrock, Claude Platform on AWS and Microsoft Foundry (hosted on Anthropic or on Azure) all give the Messages API the status Beta for these toolsets. They also work only with select models, and the model list varies by platform, so confirm that your model is listed where you deploy.